**Supplying a Foundry API key to the server**

When a self-hosted Claude Managed Agents server authenticates to Microsoft Foundry with an API key, the key comes from the server's environment. Kubernetes installs keep it in a Secret called `cma-server-upstream`, or in a differently named Secret if `earlierNames: true` appears in the server values file. Compose installs pass it to the server as a variable. Either way, the variable's name is `ANTHROPIC_FOUNDRY_API_KEY`.